# Questions and answers: the tunnel client's connection to Anthropic

These answers concern MCP tunnels in Claude Enterprise. For research preview tunnels, they hold on release 3.0.0 or later. The tunnel client is the component that connects an install to Anthropic.

**Which command shows that the connect token was accepted?**

On Docker Compose, run this in the deployment directory:

```bash
docker compose logs tunnel-client | grep -E "relay authenticated|at capacity"
```

Acceptance appears as `relay authenticated`. Good output lists your route names on those lines and includes no `at capacity` line.

**What differs on Helm?**

You also check the pods, each of which should show `2/2` under `READY`:

```bash
kubectl -n mcp-tunnel get pods -l app.kubernetes.io/component=gateway
kubectl -n mcp-tunnel logs -l app.kubernetes.io/component=gateway -c tunnel-client --prefix --tail=-1 |
  grep -E "relay authenticated|at capacity"
```

**Do those lines mean the tunnel is working now?**

No. They prove neither a current connection nor a correct domain and certificate. A tool call, possible once the server has a connector, is the next test.

**A request failed. How do I check the connection then?**

On Helm, verify that each pod is Ready, since a pod needs at least one connection to reach that state. On Docker Compose, run the `doctor` command from the troubleshooting case "The tunnel client never connects."

**Can I stop if `doctor` passes?**

No. Follow the case that matches the result, and that includes a pass.

**How much log should I read for a failed request?**

Read the last 15 minutes from the tunnel client and from the proxy, `mcp-proxy`. On Docker Compose:

```bash
docker compose logs --since 15m tunnel-client
docker compose logs --since 15m mcp-proxy
```